The routing workflow pattern categorizes each request with a Claude call and forwards it to a specialized pipeline. It is especially valuable for customer service bots and content generation tools built with the Claude API. More generally, it suits any application in which the right response depends heavily on understanding what type of request is being made.